A team that reaches Claude through Microsoft Foundry has a deployment in one of two places, and the names of the options say which: Hosted on Azure or Hosted on Anthropic. Those are the two hosting options that Claude in Microsoft Foundry offers. Some arrangements span both of them. Eligible customers, for instance, can request legacy zero data retention (Legacy ZDR) whichever hosting option they use, subject to Anthropic's approval.